**No need to trim unreadable reasoning before rerouting a conversation**

Suppose a conversation holds thinking blocks, the reasoning from earlier turns, and the next request goes to a model that can't read some of them. The Messages API discards the unreadable blocks and charges nothing for them, so the right move is to send the complete history as before. This is how model switches to or from Claude Sonnet 5.6 are handled, whether a fallback, a router or a rollback caused the change.